"Immutable per version" describes the agent object in Claude Managed Agents, where an agent is the persistent definition that carries a model, a system prompt and tools. Once a version of that agent exists, its contents stay fixed. An update that changes the agent produces a new version and leaves the earlier one as it was. In the Java SDK, where Managed Agents sits under `client.beta()`, the version of an agent is read with `agent.version()`.

```java
System.out.println("Agent " + agent.id() + " at version " + agent.version());
```